**Q: Surely chaining prompts covers everything. Why would anyone have used Claude for Sheets instead?**

An evaluation answer in the Claude Cookbook guide "Retrieval augmented generation" (published July 2, 2024) credited Claude for Sheets with two advantages over chained prompts, based on the documentation of that time.

The first was parallel testing. Claude for Sheets could run prompts in parallel across evaluation suites, which the answer described as more efficient than working through chained prompts in sequence. The second was fit for office work: tasks such as survey analysis and data processing suited Claude for Sheets better than a prompt chain.